**Session's on my laptop. How do I get "Continue in project" for it?**

Connect it through Remote Control, with **Require trusted devices** turned off for your account. From a Claude Code project (Projects are in public beta), Claude can't read the transcript of a session that connected while that setting was on. With the setting off:

1. If the session isn't connected yet, run `/remote-control` in it. If it connected while **Require trusted devices** was on, disconnect it and connect it again first.
2. In a browser at claude.ai/code, find the session's row in the sidebar, open its menu, and pick from **Move > Continue in project**.

Team and Enterprise plans don't show **Continue in project** in a session's sidebar menu.